**Running one hook in PowerShell on Windows**

A Windows user who wants a Claude Code hook to execute a PowerShell command such as `Write-Host` can choose PowerShell hook by hook. The PowerShell 7 and later executable, `pwsh.exe`, is detected automatically, with `powershell.exe` (Windows PowerShell 5.1) as the fallback. The choice is made by giving the command hook a `shell` field whose value is `"powershell"`:

```json
{
  "hooks": {
    "PostToolUse": [
      {
        "matcher": "Write",
        "hooks": [
          {
            "type": "command",
            "shell": "powershell",
            "command": "Write-Host 'File written'"
          }
        ]
      }
    ]
  }
}
```